Suppose a Claude API request names a model that exists but that your organization cannot use. The API answers with the status and error type that it also uses for a model that can't be found and for an endpoint that it doesn't recognize: HTTP 404 with type `not_found_error`. Check the endpoint, the model ID and your organization's model availability instead of retrying.